**Group spend limits in Claude Enterprise**

A group spend limit assigns a per-user monthly spend limit to an entire group in Claude Enterprise. Each member of the group inherits that same limit, with no need to set it person by person. It is the most scalable way to manage consumption in mid-to-large organizations, and it is where admins should start when configuring spend limits.